**When requiring a tool call returns a 400**

Requiring a tool call isn't possible on every Claude model. Where forced tool use is unsupported, the Claude API answers with HTTP 400 and the `invalid_request_error` message `tool_choice: type "tool" and "any" are not supported for this model.` Merely counting tokens for such a request fails the same way on the token counting endpoint. The field to check is `tool_choice`: types `any` and `tool` cause the error, while `none` and the default `auto` are valid.